**Q: Our system prompt has grown to pages of rules, plus helper tools and guardrails, all added for Claude Opus 4.8. Keep everything when we adopt Claude Fable 5, to be safe?**

Review it instead of carrying it over untouched. Claude Fable 5 behaves differently from Claude Opus 4.8 in several ways, and those differences might call for updates to your prompts or your scaffolding, the code and tooling that surround the model.

The review should also ask what can go. A capability improvement of this size is a good occasion to re-evaluate whether each instruction, tool and guardrail is still needed. Go through them one by one with Claude Fable 5 in mind, and decide which to keep, which to change and which to remove.